After reading a chat summary of late-fee terms across a health plan's provider contracts, a pricing analyst wants to look underneath it: what was found in each contract, which quotes support it, and what calls were made along the way. He searches his project folder for a report file and finds none.

No such file exists. The Contract Reasoning skill in Anthropic's experimental Claude for Healthcare plugin keeps the whole run in its local SQLite database, and nothing else is written. The findings, citations, judgment calls and learned facts all stay queryable there through the `sql` tool, one of the typed tools of the local MCP server that ships with the plugin. That server owns the database, and all reads and writes flow through its tools, so `sql` is his route to the full run.